A developer at a logistics company is packaging instructions so that Claude can read shipping manifests, check test suites and write internal docs. Her folders are labeled "Manifest Stuff" and "DocsV2", and teammates cannot tell what each one does.

On Claude Platform, these packages are Agent Skills, and each has a `name` field in the YAML frontmatter of its `SKILL.md` file. Anthropic suggests the gerund form, a verb plus -ing, because it makes the activity or capability plain. Examples include `processing-pdfs`, `analyzing-spreadsheets`, `managing-databases`, `testing-code` and `writing-documentation`.

Her current labels also break the format rule: `name` accepts only lowercase letters, numbers and hyphens, so capitals and spaces must go. A valid name for her manifest work would be:

```yaml
name: processing-manifests
```